**Plain Helm or Argo CD: triggering MCP tunnel setup after the domain is removed**

How setup gets rerun depends on your deployment tool. This step belongs to a domain or ID correction on a Claude Enterprise MCP tunnel whose server certificate setup issues (release 3.0.0 or later for research preview tunnels), and it comes immediately after the stored domain is removed. Argo CD does it with a full sync and leaves out `setup.force`. Plain Helm upgrades to the chart version and digest you recorded, shown here with the default install name and `--set setup.force=true`:

```bash
helm upgrade mcp-tunnel \
  oci://us-docker.pkg.dev/anthropic-public-registry/charts/tunnel:<chart-version>@<chart-digest> \
  -n mcp-tunnel \
  -f values.yaml --set setup.force=true &&
  kubectl -n mcp-tunnel rollout status deployment/mcp-tunnel &&
  kubectl -n mcp-tunnel get pods -l app.kubernetes.io/component=gateway
```